**Q: Is the workspace ID mandatory for every call with `AnthropicGoogleCloud`? One of my scripts only touches organization endpoints.**

That script can skip it. `AnthropicGoogleCloud` is the Anthropic Python SDK client for Claude Models on Google Cloud (Anthropic managed). When it derives its own URL, `workspace_id` is required for every route except those under these three paths:

- `/v1/organizations`
- `/v1/user_profiles`
- `/v1/compliance`

Those organization-level routes are sent to the project's organization endpoint and need no workspace ID. Everything else, such as a Messages call, needs one. Workspace IDs look like `wrkspc_...`, and you supply yours through the argument or the `ANTHROPIC_GOOGLE_CLOUD_WORKSPACE_ID` environment variable:

```python
from anthropic import AnthropicGoogleCloud

client = AnthropicGoogleCloud(
    project="your-gcp-project",
    location="us-central1",
    workspace_id="wrkspc_...",
)
```